Four caller values can be listed on certain Claude Messages API tool definitions. One is `"direct"`, and the other three carry the names of code execution versions 20250825, 20260120 and 20260521. Both the custom `Tool` and the web fetch tool `WebFetchTool20250910` accept them in an optional array named `allowed_callers`, shown here with every permitted value.

```json
"allowed_callers": [
  "direct",
  "code_execution_20250825",
  "code_execution_20260120",
  "code_execution_20260521"
]
```